Every month, a finance manager at a mid-sized retailer has to look at marketing results, sales figures and finance numbers together. His company already uses Coupler.io, and he would like to ask his questions about the data in Claude.

The Coupler.io plugin in the Claude marketplace is built for this case. It connects Claude to the user's Coupler.io data flows, so the analysis takes place within Claude. The kinds of data it covers are multi-channel marketing, financial, sales, e-commerce and other business data. Through the connection, a user can query marketing, sales and finance metrics from hundreds of sources. Those three groups of metrics are the ones the manager reviews each month. He sets the plugin up from its marketplace page through the "Add to Claude" link.